Priyanka administers the gateway in front of her company's agent platform. She is drawing up a naming list for internal HTTP headers and for small JSON files served at standard locations, and she does not want a home-grown name to clash with something the protocol owns.

Two entries belong on her "already taken" list because of the Model Context Protocol Events extension, which lets MCP clients subscribe to happenings in upstream systems such as Slack or PagerDuty. SEP-3415, the proposal for Events (created 2026-10-05, status Final), reserves both of these for the extension:

- the HTTP header `X-MCP-Subscription-Id`
- the well-known path `/.well-known/mcp-webhook-receiver.json`

Priyanka marks both as unavailable for internal purposes and gives her own headers and files other names. For authoritative requirements she consults the current MCP specification, because the SEP preserves only the design as accepted.